A developer building a contract review tool uploads each agreement once and later wants to show the original to the reviewer. Her plan was to fetch the bytes back from Anthropic instead of keeping her own copy, but every attempt returns a 400 error.

This is how the Files API on Claude Platform works. Downloads are available only for files that skills or the code execution tool created, and files you upload yourself cannot be downloaded. The metadata tells the two apart: a file is downloadable only when it shows `"downloadable": true`. In the Python SDK she can inspect it first:

```python
file = client.files.retrieve_metadata(file_id)
print(file)
```

For the review tool, that means holding the original agreements in her own storage and using downloads only for outputs that Claude generates.